# Comparison: four things Claude could newly do, and the condition behind each (Claude Desktop, 3P)

Claude Desktop v20.10192.0 (2026-12-29) widened what Claude could do in third-party (3P) deployments. The table sets each ability beside the condition that enabled it.

| Ability | Condition |
|---|---|
| Offer one-time sign-in codes in the built-in browser | `builtinBrowserSignInCodesEnabled` is `true` |
| Answer with a chart, quiz, or other card | `mcpAppWidgetsEnabled` is on |
| Attach files to Gmail messages, save to Google Drive | `mcpFileUploadsEnabled` is `true` |
| Stop asking about most websites | `autoModeEnabled` is `true` and the model supports Auto mode |

The sign-in code feature was off by default and could not be found in the Enterprise Admin Console. Claude looked for the code in connected apps such as email, the user approved each one, and the code stayed in the chat and its logs.

Cards belonged to Interactive content, also off by default. Pictures required web search through Brave, with `imgs.search.brave.com` allowed. The cards were omitted from OpenTelemetry, and the setting had no effect on connectors' widgets, which showed either way.

File uploads had a further condition for Microsoft storage: Claude could save to OneDrive and SharePoint if the organization hosted the Microsoft 365 connector itself.

The website change came with an extension of Skip all approvals, the task choice under which Claude acts without asking. It applied where the Enterprise Admin Console managed Claude Desktop, and there Skip all approvals in tasks also covered Claude in Chrome.